Scite is an entry in the Claude marketplace, found at claude.com/marketplace/plugins/scite, and it can be added to Claude from that page. Its tagline reads "Evidence-based answers grounded in research." According to the listing, Scite delivers answers that are grounded in peer-reviewed research, and users are able to verify that research themselves.